Recording that a version in a hillclimb eval concerns a skill, rather than the system prompt, tools or code, takes one optional string. A short name and a description can accompany it, and these are optional as well; an id such as `"baseline"` or `"v1"` is the sole requirement. All of them live on the `Variant` object of the hillclimb/v2 `state.json`, where `target` accepts `"skill"`, `"system_prompt"`, `"tools"` or `"code"`.

```json
{ "id": "v1", "label": "Shorter skill", "description": "Trims the skill text", "target": "skill" }
```